Reviewing an invoice in Mitratech TeamConnect, going through its line items, and checking timekeeper rates and hours are tasks that can be done from within Claude. The Claude marketplace listing for the Mitratech Legal plugin names these among the things Claude can do once the plugin connects it to the Mitratech Legal Platform with ARIES™.